The Amass Connector, a life sciences connector for Claude, provides one search tool for each of its six data collections, which it calls Cores: BioMedCore, DrugCore, GeneCore, PatentCore, RegulatoryCore and TrialCore. PatentCore is in Preview. The six tool names differ only in the Core name they contain:

```
search_amass_biomedcore_records
search_amass_drugcore_records
search_amass_genecore_records
search_amass_patentcore_records
search_amass_regulatorycore_records
search_amass_trialcore_records
```